**If we switch from calling Anthropic directly to using Claude via a cloud provider, we just bring our existing Anthropic credentials along, right?**

That assumption doesn't hold. On a cloud platform, requests to Claude authenticate with that platform's own credentials, so plan to set up access on the provider's side as part of the move.

Both routes are available: the first-party Claude API at `https://api.anthropic.com`, and cloud platforms on AWS, Google Cloud or Microsoft Azure. Four considerations drive the choice between them: the infrastructure you already run, feature availability, compliance requirements and pricing preferences. Give feature availability a close look before switching, because it varies by platform, and confirm that whatever you rely on today is offered on the platform you're moving to.